Writing each assessment from scratch was tedious for Anthropic's lawyers, even when the documents followed similar patterns. As of December 2025, a lawyer can ask Claude for a new one modeled on past examples. Two pieces make this work: MCP (Model Context Protocol) servers that link Claude to a Google Drive folder of earlier assessments, and a Skill, an instruction file covering format and concerns. Together they form the legal team's workflow for privacy impact assessments, or PIAs.